A procurement analyst at a manufacturer on a Claude Enterprise plan files a help desk ticket about what looks like a bug. When she starts a Claude Cowork task in the desktop app, it opens in one approval mode, and when she starts one beside a supplier's site in Chrome, it opens in another.

This is expected on Enterprise plans. New tasks outside the Cowork side panel in Chrome still start in "Manually approve." Inside the Cowork side panel in Chrome, new tasks already start in "Automatically approve." The organization setting **Start new tasks in "Automatically approve" mode**, in **Organization settings > Capabilities**, applies to the side panel now, and turning it off keeps "Manually approve" as the default. The analyst can also switch modes herself within any session.